Compaction is how the Claude API lets a lengthy conversation or agent task carry on within the context window. Claude produces a summary on the server, and that summary stands in for the older turns. Because the summarizing happens on the server, the developer writes no summarization code. The feature comes in two kinds, compaction on demand and compaction at a token threshold, and both are in beta.